GDPval (OpenAI, 2025) is a benchmark that grades knowledge-work deliverables against task rubrics. Anthropic ran 210 tasks from the released gold set, with one attempt per task, on August 2, 2026, for its Claude Platform guide to optimizing for cost and intelligence. Because a Claude model served as the grader, the absolute GDPval scores that Anthropic reports may differ from published results.